**I keep writing loops in Ruby to continue responses that hit `max_tokens`. Does the Anthropic SDK have something built in for this?**

It does, in beta: `Anthropic::BetaAutoResumeMiddleware`. The middleware finishes turns that stop early, so a single call returns the whole turn. Add it when you build the client:

```ruby
client = Anthropic::Client.new(middleware: [Anthropic::BetaAutoResumeMiddleware.new(max_resumes: 3)])
```

Three kinds of stop trigger it: `max_tokens`, the server timeout and `pause_turn`. In each case it sends another request that continues where the response stopped. `max_resumes: 3` allows at most three resumes of one turn, and a turn that reaches the limit comes back as it is. The API does not resume every request, for example one with a small `max_tokens`.